**Can I turn off multiple tool calls per response on the Claude API, or am I stuck handling them?**

You have a choice. A single Claude API response can contain several tool calls at once, a capability called Parallel Tool Use, and parallel calls can be disabled if you don't want them.

If you leave them on, part of the responsibility sits in your code. Parallel calls keep working only when the tool results that you send back follow the result-formatting rules for Parallel Tool Use. The feature also has execution semantics that describe how several calls in one response are handled. So either disable parallel calls, or support them by respecting those semantics and formatting results by the rules.